**Q: The gateway connection check in Claude Tag keeps saying it can't run. Am I stuck until it works?**

You can connect without it. If "The check can't run right now. Try again later, or skip the check and record why." persists after you've waited a few minutes and retried, do this in the dialog on the **Federated agent access** page:

1. Select the **Skip the check** option.
2. Enter a **Reason for skipping**.
3. Click **Connect without the check**.

The gateway is then connected without a passed check on record. To record a passed check, remove the gateway later and reconnect it. These changes need an organization Owner or an admin with full Claude Tag management permission.